A helper function in a podcast research agent rebuilds each assistant message from just the tool name, ID and input before returning the lookup's result. Its author assumed that the reasoning in Claude's response was only for display and could be discarded.

That reasoning is interleaved thinking, which Claude does between tool calls, and its blocks belong in the conversation. On the Messages API, each response must be sent back whole, with its thinking blocks, when the next `tool_result` is returned. In Python, where `tool_use_id` is the ID of Claude's `tool_use` block and `result` is the tool's output text:

```python
messages.append({"role": "assistant", "content": response.content})
messages.append({
    "role": "user",
    "content": [
        {
            "type": "tool_result",
            "tool_use_id": tool_use_id,
            "content": result,
        }
    ],
})
```

Caching is affected too. With interleaved thinking, more thinking blocks sit between tool results, so dropping or clearing one invalidates more of the cache.